The finance team at Hana's company saw Claude pull data from an internal API in the engineering Slack channel and wants the same. Hana, an admin with full Claude Tag management permission, tries to register the company's OAuth 2.0 server a second time and reads: "This token endpoint is already connected in the bundle".

Registering again is the wrong move. In Claude Tag's federated agent access, this message says the authorization server already has its one connection. That connection sits in an access bundle, and Claude uses it in the channels where the bundle applies. Hana should apply the existing bundle where finance needs the server. One caution: a place added to a bundle gets everything else in that bundle too. New threads pick up the connection on their own.